**Delete, keep or add `speed` on a manual fallback retry**

`speed` can be handled in three ways when your own code resends a refused Claude API request to a fallback model.

- **Delete it** to run the retry at standard speed. A credit token from the refusal stays valid.
- **Keep it** only if you have fast mode on the fallback model, and send any beta that fast mode needs there.
- **Add it** to a request that lacked it, and the credit token is no longer valid.